**Running Claude Code with `claude -p`. `WebFetch` isn't in the `tools` list of the init event. Is web fetching disabled?**

Not necessarily. Look at `agents` in the same `system/init` event. In `claude -p` and the Agent SDK, the combination of `agents` listing `web-fetch` and `tools` omitting `WebFetch` indicates that the built-in `web-fetch` subagent is the one fetching pages for Claude.

Don't rely on `agents` alone, though. After you turn the subagent off, `web-fetch` remains in `agents`. The field that changes is `tools`, where `WebFetch` reappears because Claude is calling the tool itself again.